**Q: I assume Zoom's Reports API can give me meeting minutes for a single user over a date range. True?**

True. The minutes-calculation guide in the partner-built Zoom plugin (anthropics/knowledge-work-plugins) does it with `getUserMeetingReport(userId, from, to)`, which calls `GET https://api.zoom.us/v2/report/users/{userId}/meetings` with `from`, `to` and `page_size: 300`. The function sums each meeting's `duration` and returns the result as `totalHostMinutes`. It also reports the number of meetings as `totalMeetings`, along with the user ID, the period and the meeting list.

```javascript
const response = await axios.get(
  `https://api.zoom.us/v2/report/users/${userId}/meetings`,
  {
    params: { from, to, page_size: 300 },
    headers: { 'Authorization': `Bearer ${accessToken}` }
  }
);

const totalMinutes = response.data.meetings.reduce(
  (sum, m) => sum + m.duration, 0
);
```